A cautious upgrade to Claude Sonnet 5.6 can begin with a review that changes no files. Claude produces one when asked through the `/claude-api` command:

```text
/claude-api list what breaks moving to claude-sonnet-5-6. Don't edit code.
```

Prompt revisions can be restricted to behavior that the developer approves:

```text
/claude-api update this project's prompts for claude-sonnet-5-6. Only fix behavior that I confirm.
```

Full migration of a project and building a small new app go through the same command.